**Q: I need an `age` between 0 and 120 and a `nickname` of at least two characters in Claude's JSON. Does it matter if I define that in Pydantic or as a hand-written schema?**

It does. Claude structured outputs don't support `minimum`, `maximum`, `multipleOf`, `minLength` or `maxLength`, so value ranges and string lengths can't be expressed in the schema that the API receives.

With a Pydantic model in the Python SDK, or a Zod schema in the TypeScript SDK, this is handled for you. The SDK removes those constraints from the schema it sends and validates them client-side. A raw schema placed in `output_config` gets no such treatment and is sent unchanged. If you write the schema by hand, leave those five keywords out and check age and nickname in your own code.